**I've implemented plenty of OAuth, but how do an MCP client and server tell each other that they support one of the auth extensions? Is there a special handshake?**

The authorization extensions have no negotiation scheme of their own. OAuth Client Credentials and Enterprise-Managed Authorization both use the standard Model Context Protocol (MCP) extension negotiation mechanism, which has two sides:

- **Client:** it declares support in the `extensions` field of `io.modelcontextprotocol/clientCapabilities`, which it sends in the `_meta` of each request.
- **Server:** it advertises its supported extensions in the capabilities returned by `server/discover`.

Note that the client's declaration travels with every request. Explicit client support is required, since neither extension is active by default.